# Code review: adding tool-result clearing to a Python agent

**Change under review.** An agent on the Claude API that uses prompt caching gains tool-result clearing, which replaces old tool results with placeholders server-side.

```python
context_management = {
    "edits": [
        {
            "type": "clear_tool_uses_20250919",
            "trigger": {"type": "input_tokens", "value": 30_000},
            "keep": {"type": "tool_uses", "value": 4},
        }
    ]
}
```

**Comment 1: the beta is missing.** The edit type is right and it sits in the `edits` array of `context_management`, where it belongs. Enabling the feature also takes the beta `context-management-2025-06-27`, and this change never sends it.

**Comment 2: account for the cache.** Clearing invalidates cached prompt prefixes. Every firing therefore incurs cache write costs, though the requests that follow can reuse the newly cached prefix. A firing that frees only a handful of tokens would cause that invalidation for little gain. Please add `clear_at_least`, which ensures that a minimum number of tokens is removed each time clearing fires, so the invalidation is worth it.

**Revised version:**

```python
betas = ["context-management-2025-06-27"]

context_management = {
    "edits": [
        {
            "type": "clear_tool_uses_20250919",
            "trigger": {"type": "input_tokens", "value": 30_000},
            "keep": {"type": "tool_uses", "value": 4},
            "clear_at_least": {"type": "input_tokens", "value": 10_000},
        }
    ]
}
```

**Reviewer's note.** This now matches a typical configuration: a trigger at 30,000 input tokens, the four most recent tool uses kept, and at least 10,000 input tokens cleared per firing. Note that the units differ by setting, since `trigger` and `clear_at_least` use `input_tokens` here while `keep` uses `tool_uses`. Approved once `betas` is passed on the request alongside `context_management`.